**Why an RTMS bot may keep dropping and retrying**

Too many connection attempts can lead to rate limiting, which is worth checking when a Zoom Real-Time Media Streams (RTMS) bot cycles through reconnects before abandoning the session. CPU, memory and network on the server should be watched as well. Both recommendations come from the RTMS Bot guide of the partner-built Zoom plugin in Anthropic's knowledge-work-plugins repository, where they are the last two of four steps under the heading "Frequent Reconnections".